**Q: Odd one: the Claude Code Bedrock setup wizard lists my models as `unreachable`, yet chatting with Claude works fine. I chose "Use credentials already in my environment". What's wrong?**

Check your Claude Code version. Before v2.1.261, the credential lookup that the wizard ran for its model checks under that option trusted only the runtime's default certificate store. If you sat behind a TLS-inspecting proxy whose root certificate lived only in the operating system's store, the affected requests failed with `unable to get local issuer certificate`, or the wizard marked models as `unreachable`. Inference requests kept succeeding, which matches what you see.

Update Claude Code to v2.1.261 or later, then run `/setup-bedrock` again to reopen the Amazon Bedrock wizard.